# Decision guide: optional fields on a custom tool in the Claude beta Messages API

A custom tool (`BetaTool`) in Anthropic's beta Messages API has several optional fields that govern loading, streaming, validation and callers. Four questions cover them.

**Should the tool be present from the start?** If it should stay out of the initial system prompt, set `defer_loading` to true. The tool then loads only when tool search returns it through a `tool_reference` block, whose `tool_name` can be 1 to 256 characters long.

**Should its input arrive piece by piece?** The field `eager_input_streaming` has three states:

- With `true`, input parameters stream incrementally as they are generated, and types are inferred on the fly instead of the full JSON output being buffered.
- With `false`, streaming is off for this tool, even when the fine-grained-tool-streaming beta is active.
- With `null`, the default, the tool follows the default behavior based on beta headers.

**Must names and inputs be validated?** Choose `strict: true`, which guarantees schema validation on tool names and inputs.

**Which callers are allowed?** List them in `allowed_callers`. The accepted values are `"direct"` and three code execution versions: `"code_execution_20250825"`, `"code_execution_20260120"` and `"code_execution_20260521"`.

The code execution versions differ from one another. Version `code_execution_20260120` adds REPL state persistence to `code_execution_20250825`. That persistence applies with programmatic tool calling, and it means Python interpreter state, such as variable bindings, carries across requests that reuse the container.

These fields on a tool definition defer loading, turn streaming off and validate the schema:

```json
{
  "defer_loading": true,
  "eager_input_streaming": false,
  "strict": true,
  "allowed_callers": ["code_execution_20260120"]
}
```